The agri-mcp.tcit.cl connector, which lets Claude work inside the AGRI farm-management platform, requires an AGRI account. Its Claude marketplace listing sets two limits on what Claude does there. First, actions run with the permissions of the connected user. Second, actions are scoped to that user's tenant in AGRI.